"#1 Priority" is the section of a Business Pulse report that names one specific thing for the owner to act on today. The business-pulse output template in Anthropic's Small Business plugin asks for it to name amounts, people and deadlines. It rejects vague advice, giving "review cash flow" as an example of what not to write. The section sits just before the Appendix, after the Watch List.